A librarian building a browser-based catalog wants the plain words of every page of a PDF report in one string, with each page marked. The pdf skill's REFERENCE.md in Anthropic's anthropics/skills repository shows how with pdfjs-dist, the package for PDF.js, Mozilla's JavaScript library for rendering PDFs in the browser.

The code loads the file with `pdfjsLib.getDocument('document.pdf')` and awaits its `.promise`. It then loops from page 1 to `pdf.numPages`, fetching each page with `pdf.getPage(i)`. Calling `page.getTextContent()` returns a list of items, and joining each `item.str` with spaces gives that page's text.

```javascript
import * as pdfjsLib from 'pdfjs-dist';

async function extractText() {
    const loadingTask = pdfjsLib.getDocument('document.pdf');
    const pdf = await loadingTask.promise;
    let fullText = '';
    for (let i = 1; i <= pdf.numPages; i++) {
        const page = await pdf.getPage(i);
        const textContent = await page.getTextContent();
        const pageText = textContent.items
            .map(item => item.str)
            .join(' ');
        fullText += `\n--- Page ${i} ---\n${pageText}`;
    }
    return fullText;
}
```